A brewery's label-compliance checker sometimes returns nothing useful, and the developer's error handler never fires. That handler switches on the job's status field and has a branch waiting for something like "error."

The branch is unreachable in Claude Managed Agents. A session, the stateful interaction between a client and an agent, has four status values: `rescheduling`, `running`, `idle` and `terminated`. None of them is an error status. Problems are reported in the session's event stream instead, as events of type `session.error`.

The fix is to move error handling into the code that reads the stream: when an event's type is `session.error`, log it and raise the alert there. The status field remains useful for knowing whether the agent is working, waiting for input, being rescheduled or finished, but the stream is where errors surface.